**Q: My understanding is that the Consequences part of an ADR from the Engineering plugin's `/architecture` skill includes things to come back to later, and not only the upsides and downsides. Correct?**

That's right. In the Architecture Decision Record (ADR) template used by the `/architecture` skill of Anthropic's Engineering plugin, Consequences records three things: what becomes easier, what becomes harder, and what the team will need to revisit. The template writes them as three bullets:

```markdown
## Consequences
- [What becomes easier]
- [What becomes harder]
- [What we'll need to revisit]
```

Consequences sits after Trade-off Analysis and before Action Items. The Engineering plugin is published in the anthropics/knowledge-work-plugins repository on GitHub.